# Briefing: Sumsub in the Claude marketplace

**What it is.** Sumsub has a listing in the Claude marketplace on claude.com, where it appears under the tagline "Verify identities, businesses, and prevent fraud." The integration brings compliance operations into Claude, and it does so by connecting to the user's own Sumsub account.

**What a user can request.** According to the listing, requests are made in plain language and cover three kinds of action. A user can onboard applicants, can generate verification links, and can pull live data. The listing names five subjects for that live data:

- identities
- businesses
- transactions
- AML (anti-money laundering) screening cases
- fraud networks

**Which jobs it is meant for.** The listing also describes four larger pieces of work that it says can be done without clicking through the Sumsub Dashboard:

1. Triaging the review queue by risk.
2. Assembling due-diligence dossiers.
3. Investigating suspicious activity.
4. Drafting regulatory reports.

**How the two lists relate.** The first list covers single actions and the data that Claude can fetch from the connected Sumsub account. The second covers the compliance tasks that the listing offers as an alternative to working in the Dashboard. In the case of regulatory reports, the listing's verb is "draft." All of these capabilities are the listing's own description of the integration.